**Q: Say the close turns up a pile of problem transactions and I'm short on time. With the month-end-prep skill, am I stuck until I fix them all?**

You have a way past, but you must ask for it. The month-end-prep skill in Anthropic's small-business plugin tells Claude to present the count, for example "14 transactions need attention," and list the items so you can resolve them in the ledger before proceeding. Claude is instructed not to advance with open items unless you explicitly say "skip for now." The default is therefore to hold at that step while you fix things in your ledger, and that phrase is what lets the close continue with items still open.